**Letter quality in the Decision & Notification subskill**

Decision & Notification, the second subskill of the Prior Authorization Review skill in Anthropic's anthropics/healthcare GitHub repository, generates a notification letter for a health insurance payer's authorization decision. The first of its implementation hints for Claude is "Professional letter quality: These go to providers and members". The audience is therefore the stated reason for the standard. Every such letter must also open with a disclaimer that marks it as an AI-assisted draft requiring review.